Rounds 1-2 of prompt editing are where the wins usually come in an eval-driven cost-reduction search for a Claude app. A round here means revising the prompt and scoring the new variant on the eval against the current best version. The pattern reflects measured behavior on representative benchmark evals, so a team should re-measure it on its own eval. It fits the search's limit of roughly 3-4 prompt rounds per model.